One Claude Messages API response can contain a call that the API has postponed next to a call that your code must execute:

```json
{
  "stop_reason": "tool_use",
  "content": [
    {
      "type": "server_tool_use",
      "id": "srvtoolu_01HxbWnMRmbWyMfUtJKC45rA",
      "name": "web_search",
      "input": { "query": "example article" }
    },
    {
      "type": "tool_use",
      "id": "toolu_01PjgRJLbXrXEMZwDNYLnBqk",
      "name": "run_command",
      "input": { "command": "uname -a" }
    }
  ]
}
```

Here the search has no result block, which is all that shows it hasn't run. A postponed call can also be an `mcp_tool_use` block. This shape appears when Claude's parallel tool calls combine a server tool with a tool executed by your application, known as a client tool.